**After deployment, what name should I look for, and why is the Claude add-in asking to change documents?**

Expect two names. The Microsoft 365 admin center and Office list the Claude for Microsoft 365 add-in as **Claude for Government**, while the button on the ribbon is labeled **Claude**. The manifest, the XML file you upload to deploy the add-in, installs Claude in Excel, Word, and PowerPoint and asks Office for permission to read and change the open document. That permission is how Claude edits the workbook, document, or presentation a user is working in. In Claude for Government, the add-in is in early access.